An engineering manager reviews the logs of a LlamaIndex prototype and sees a string of requests to Anthropic after a single user question. She asks whether the code is looping by mistake.

Several calls per query also appear when LlamaIndex's `SubQuestionQueryEngine`, which breaks a complex query into sub-questions, runs in the Claude Cookbook recipe published March 1, 2024. That recipe's Python code sets Claude Opus 5.5 as the LLM. For "Compare revenue growth of Uber and Lyft from 2020 to 2021", which generated 4 sub-questions, the log showed this line six times:

```
HTTP Request: POST https://api.anthropic.com/v1/messages "HTTP/1.1 200 OK"
```

One request came before the sub-questions were listed, four accompanied the four sub-answers, and one came at the end. By contrast, each query to a single-document engine in the same recipe logged one request.